**Do I have to backfill placeholder thinking blocks into old assistant turns before using adaptive thinking on the Claude API?**

No backfill is needed. With adaptive thinking, an assistant message that has no thinking block is valid. That includes history written by a model that didn't think, or under a setting where thinking wasn't used, so such turns can go into `messages` as they are.

This is about messages that never had thinking blocks. Where Claude did produce them, the usual rules hold: a request that returns tool results must carry every thinking block of the turn in progress, and dropping part of a run of blocks returns a 400 error.